**Q: If I hand Magnific Agent a big job, I figure it starts burning credits right away and I only see the cost afterward. True?**

No. Magnific Agent, the Claude-based agent on Magnific's AI creative platform, shows approval and cost cards before any credits are spent. For long runs, spending limits and hard-stop guards keep the work inside budget. These controls surround a process with many steps: asked for a launch video, for example, the agent plans the work, chooses generation models, calls Magnific's image, video, audio and upscaling tools, reviews the results and iterates. The cards act at the front of spending, and the limits and guards act while a long run is under way.